A patent agent wants to see, piece by piece, how a drone's landing gear compares with a competitor's patent wording, with the hard judgment calls left to an attorney.

The `fto-triage` skill in the ip-legal plugin of Anthropic's claude-for-legal repository builds a claim chart for each independent claim of each selected patent. The memo quotes the exact claim text and then charts every element:

```markdown
| Element | Practiced by the product? | Basis |
|---|---|---|
| [element 1] | [yes/no/possibly] | [mapping or gap] |
```

Next comes a literal read: every element maps, one or more elements do not clearly map, or claim construction is dispositive on an element. The doctrine of equivalents, which asks whether a missing element differs only insubstantially, appears as a flag only, and a plausible read requires attorney construction. Indirect (induced or contributory) and divided infringement are also flags only, and they require attorney analysis.